The PR Review Toolkit plugin, part of Anthropic's `claude-plugins-official` repository, has a README stating that Claude may use the plugin's review agents proactively, based on context. The pairings it gives are `code-reviewer` after writing code, `comment-analyzer` after adding docs, `type-design-analyzer` after adding types, and multiple agents as appropriate before creating a pull request. The README's word is "may", so this is described as a possibility.